An aquarium's developer assumes the older-looking trust entry for the exhibit-maintenance tools can go. Age is not the test on a Claude Enterprise MCP tunnel.

Build a list of the certificate authorities (CAs) that the tunnel's installs use. An Owner or Primary Owner compares it with the non-revoked entries under **Certificates** on the tunnel's page. An entry missing from the list gets revoked; if every entry appears on it, nothing does.

A wrong guess has instant effect. Requests fail immediately on any install still using a revoked CA, and they keep failing until an Owner adds it again or you replace it.

Revoke only when a step or fix calls for it, no replacement is under way, and installs pass a tool call test on the remaining CA. Research preview tunnels need release 3.0.0 or later.